Raising or removing the session budget is how a developer keeps paused scripts alive in a Claude Managed Agents (beta) session with async tools that has reached its cap. The scripts concerned are those the server paused because the agent has a lot of unread output. The change must come before any open call on that thread gets a result, and for a call that waits on you, before you answer it. Otherwise the server ends these scripts once none of the thread's calls runs or waits on you.